In `prompts/06-post-parity.md`, the post-parity burndown prompt of Anthropic's Claude Code Migration Kit, Claude classifies every deferred-work marker (`BUG(port)`, `TODO(port)` or `PERF(port)`) into one of two categories: **fix now** or **document and close**. Each call comes with one line of reasoning. For a document-and-close row, the resolution is written next to the marker, and the marker then comes out in one reviewed change.